**Q: Seeing a `user.tool_confirmation` with "allow" in the session is proof enough to run the tool, isn't it? Scripts in our Claude Managed Agents setup can read an API key, and that can't change soon.**

In your situation it is not proof. The Python reference custom tool loop treats the first processed confirmation as the decision regardless of sender, so a script with an API key, a Claude API access token or a self-hosted worker's cloud credentials can produce that "allow" itself.

Keeping those credentials out of reach is the preferred fix. When you can't, make your own record the authority:

1. Get your user's answer.
2. Record that answer before sending the `user.tool_confirmation`.
3. Run an `ask` call (one whose `evaluated_permission` is `"ask"`) only if your record allows it.

A script's self-sent approval then has no matching record, and the tool stays unrun.